**Q: Before I run the single-agent-loop skill on our repo, I'd like to know where the money goes. Could it kick off an expensive job without telling me?**

The skill asks before every paid run. In the single agent loop kit (GitHub repository anthropics/single-agent-loop-kit), there are two kinds of cost. The audit reads code, so it costs what a Claude Code session costs. Eval runs call your model for every task, every rep (repeat of a task) and every version of the system. For that reason the single-agent-loop skill stops before each paid run and gives a token estimate based on runs it has already measured. The README recommends starting with ten tasks and two or three reps.